**Can you block resizing for a PDF sent to Claude?**

PDF pages sent through the Messages API are converted to images on the server, and the developer has no control over the resulting dimensions. The resize-as-error option that exists for images is unavailable on the `document` block. An image block placed within a document's content is still an ordinary image block, however, and can be marked. The option is the `transformations` field, set to `{ "oversized_image": "error" }`.